**Q: I was about to hardcode one "not found" string for all the memory tool commands. They're all the same anyway, right?**

The recommended strings for the Claude API memory tool (`memory_20250818`) actually vary by command:

- `view`: `"The path {path} does not exist. Please provide a valid path."`
- `str_replace`: `"Error: The path {path} does not exist. Please provide a valid path."`
- `insert` and `delete`: `"Error: The path {path} does not exist"`
- `rename`: `"Error: The path {old_path} does not exist"`

Only `view` lacks the `Error: ` prefix, only `view` and `str_replace` ask for a valid path, and `rename` reports its source field, `old_path`. These are recommendations: Claude reads whatever text your handler puts in the tool result, so different strings are allowed when your application needs them.